Some organizations require that Atlassian tokens carry scopes, which rules out the Claude Tag **Jira & Confluence** entry. Their admins start by making a fresh bundle, because a newly created bundle has no workspaces or channels attached and the token stays unusable in every channel until places are chosen for it. The connector that goes into this bundle is a custom one pointed at the Atlassian gateway, `api.atlassian.com`.